**Am I right that the Chatway plugin for Claude can actually send a reply to a customer, and doesn't stop at writing a draft?**

Yes. In the Shopify Customer Support by Chatway plugin, the skill called `chatway-ai-reply-assistant` both drafts and sends customer replies. Its marketplace description names two inputs for those replies: the conversation history and your Chatway knowledge base. The skill is meant for requests to answer live chat conversations or support tickets. Preparing reply drafts is also one of its stated uses, so asking for a draft alone is within what it does.